**Recipe: print an answer with human-readable source labels (Claude API citations, Python)**

A Messages API response to a request with citations enabled holds several `text` blocks in `content`. Concatenated in order, they form one answer. A block that states a document-backed claim has a `citations` list, while connecting blocks such as " and " or "According to the document, " have no such key. The function below works on the response's JSON form, with each block as a Python dictionary.

```python
def label(c):
    name = f'{c["document_title"]} (document {c["document_index"]})'
    if c["type"] == "char_location":
        return f'{name}, characters {c["start_char_index"]}-{c["end_char_index"] - 1}'
    if c["type"] == "page_location":
        return f'{name}, pages {c["start_page_number"]}-{c["end_page_number"] - 1}'
    if c["type"] == "content_block_location":
        return f'{name}, blocks {c["start_block_index"]}-{c["end_block_index"] - 1}'

def render(content):
    parts = []
    for block in content:
        parts.append(block["text"])
        for c in block.get("citations", []):
            parts.append(f" [{label(c)}]")
    return "".join(parts)
```

Three choices in this code follow from the citation format.

1. It branches on `type` for each citation, because one response can mix all three kinds. Plain text yields `char_location`, a PDF yields `page_location`, and a custom content document (a developer-supplied list of blocks) yields `content_block_location`. Each kind has its own pair of location fields.
2. It subtracts one from every end value, since the end is exclusive in all three kinds. PDF page 5 arrives as 5 to 6 and prints as pages 5-5. Page numbers start at 1, whereas character and block indices start at 0, so the first custom block arrives as 0 to 1.
3. It builds the name before branching. `document_index` and `document_title` appear in every kind, and the first document in the request has index 0.